"Teaching AI Fluency" and "AI Fluency for pK-12 Train the Trainer" are the two courses listed under "Teach and facilitate" in Claude Academy's AI Fluency collection. "Teaching AI Fluency" has 7 lessons and 1 quiz. "AI Fluency for pK-12 Train the Trainer" has 4 lessons. Both are meant for people who teach or facilitate AI fluency.